An organization with HIPAA readiness enabled can't use async tools in the Claude Messages API. Its requests need ordinary tool calls that each carry one final result, with no wait tool in `tools`. A conversation that already has async calls must be converted to that form before it is sent. Otherwise the API answers with a 400 `invalid_request_error` whose message includes `not available for HIPAA-configured organizations`.